**Reading the response to a spend limit approval**

After a spend limit increase request is approved through the Claude API, the response shows who submitted it (`actor`), when it was created (`created_at`), its `period`, and how, when and by whom it was resolved (`resolution`, `resolved_at`, `resolved_by`). It also includes the request's `id`, a `spend_limit`, a `spend_summary`, and a `status` whose possible values are `"pending"`, `"approved"` and `"denied"`. All of these belong to one object, whose `type` is `spend_limit_increase_request`, returned by the Approve Spend Limit Increase Request endpoint.